**I assumed the approval skill in the Automations.app Facebook plugin pushes the post live once it's ready. Is that how it works?**

No, it stops short of publishing. The facebook-post-approval-packet skill, part of the Facebook Posts Skills - Automations.app plugin in the Claude marketplace, prepares an exact handoff for an organic Facebook Page post. A human then reviews that handoff and publishes the post in their own authorized composer. The listing states the limit directly: "For organic Page posts only; not Ads, Reels or publishing." So the skill's output is a packet for a person to approve and post, and it does not apply to paid ads or to Reels.